**New analyst here. What kinds of work is the S&P - Deterministic Retrieval plugin actually meant for?**

Its Claude marketplace listing names four uses for which it calls the plugin ideal: company-specific research, financial analysis, transcript intelligence and multi-entity comparisons. The tool names line up with those uses. Among them are `get_company_summary_from_identifiers`, `get_financial_statement_from_identifiers`, `get_transcript_from_key_dev_id` and `get_competitors_from_identifiers`. All four uses draw on S&P Global data through structured queries, and the plugin is aimed at LLMs and agent-based systems that know exactly what they need.